**`driving_parameters` and `requested_not_driving`**

`driving_parameters` and `requested_not_driving` are the two ways the design-space-explore skill, in Anthropic's Claude for Manufacturing plugin, records the result of checking a CAD parameter. Both belong to the `parametric_check` block. A parameter goes under `driving_parameters` when it is confirmed to drive geometry, meaning dependent features regenerate when it changes. It goes under `requested_not_driving` when the engineer asked for it but it is not actually driving.